# Worked example: giving a marketing team Design and Slides in Claude Desktop

A company runs Claude Desktop as a third-party (3P) deployment and updated to v7.37095.0 (2026-11-24). Its marketing team wanted slide decks in the company's brand style.

**Turning the feature on.** That release added Design and Slides (beta), which let people make designs and slide decks with Claude and edit them in the app. Both were off by default. The administrator set `artifactsEnabled` and, because the team wanted both, also `artifactsDesignEnabled` and `artifactsSlidesEnabled`. A team that needed only decks would pair `artifactsEnabled` with `artifactsSlidesEnabled`.

**Applying the brand.** Design systems (beta) arrived in the same release. With a design system, Claude uses a brand's colors, type and logos. People add their own in Settings. To offer the company's design system plugin to everyone, the administrator listed it in `artifactsDesignSystemPlugins`.

**Handling approval prompts.** The team also used a live artifact that called an MCP tool. The deployment had `mcpPersistentAlwaysAllowEnabled` set to `false`, and v7.37095.0 changed live artifacts to ask for approval at every MCP tool call in that case. The exception has two parts: the organization provides the server, through `managedMcpServers` or an organization plugin, and it sets the tool to `allow`. The administrator did both.

**Explaining a quiet Cowork task.** A designer expected Claude to send messages in the middle of a task, which the release added on supported models. None came, because the deployment's `otlpContentCapture` included `userPrompts`. In v7.37095.0, including `userPrompts`, `assistantResponses` or `toolDetails` there kept Claude from sending those messages.